**Steps to limit Inference hooks to the engineering roles**

*We already exclude two roles. What's the order of operations for a trial on engineering alone?*

In the **Who is inspected** section of the Claude Enterprise Inference hooks settings page:

1. Make sure **Limit by role** is on.
2. Remove both excluded roles. An organization uses either exclusions or selected roles, never the two together.
3. Set **Inspect** to **Only selected roles**.
4. Pick the engineering roles in the dialog box that opens.

Later additions and removals happen in the role selector under **Inspect**. Only members set to **Custom roles** who hold a selected role are inspected. If you are set to **Owner** or **Primary owner**, your own prompts go uninspected in this mode, even with a selected role assigned.